**Q: A tool of ours calls our gateway from Claude Desktop, and I never put the gateway in `coworkEgressAllowedHosts` because it's added for you. Why did the calls start failing?**

Automatic addition ended in Claude Desktop v2.37337.1 (2026-10-13). Before that release, the managed configuration key `coworkEgressAllowedHosts` picked up several hosts on its own. From v2.37337.1, these were no longer added automatically:

- your inference provider's host;
- your gateway's host;
- your OTLP collector's host;
- `api.anthropic.com`.

Administrators had to list these hosts themselves if tools call them. In your case, add the gateway's host to `coworkEgressAllowedHosts`, and check whether any tool also calls the provider, the collector or `api.anthropic.com`.